So that no one has to recall the customer notice while under time pressure, it is chained straight off containment. Once containment finds suspect parts at a customer, the very next thing Claude is instructed to output is a draft notification of the escape, the term for a nonconforming part that reached a customer. This chaining is set out in `ncr-writeup`, a skill in Anthropic's Claude for Manufacturing plugin, which ranks it above every other piece of automation it contains.